After the recruiting team at a staffing firm moves its calendar tool server to a new hostname, the interview-booking agent stops starting at all. Every attempt to begin a run comes back rejected, although the server itself is healthy.

A host check explains it. In a Claude Managed Agents (beta) cloud environment with `limited` networking and `allow_mcp_servers` off (the default), session creation is rejected if an MCP server's host is missing from `allowed_hosts`. The agent now declares the new hostname while the environment still lists the old one.

Replace the old entry in `allowed_hosts` with the new host, provided the firm operates or trusts it, and remember that listed hosts are also open to sandbox code. The same check runs when a session update changes `mcp_servers` (Java, PHP: `mcpServers`; C#: `McpServers`; Go: `MCPServers`), so pointing an existing session at an unlisted server is checked as well.